**How many tools come with GovTribe for Claude? I counted 24, is that right?**

That count is correct. The GovTribe listing in the Claude marketplace shows 24 tools. One is called `Documentation`, and the other 23 are search tools whose names all begin with `Search_`. The search tools break down into five for federal contracts, four for federal grants and four for state and local contracts. Three more cover federal forecasts, transactions and agencies, and one covers major defense programs. Four search vendors, contacts, government files and government-related news articles. The last two, `Search_Naics_Categories` and `Search_Psc_Categories`, search category codes.